The `ads-attribution` skill is one of 18 read-only skills in Automations.app's Ads Reporting & Optimization plugin, listed in the Claude marketplace. It tells Claude to record the attribution window and the attribution model for each platform. It also directs Claude to separate five things: clicks, views, modeled results, conversions by interaction date and conversions by conversion date.